**Which placeholders in the Compliance API's daily Security posture check silence further flags for a control, and what lifts the silence?**

The ones from rows 9, 11, and 15 of the decision table, which are stand-in records keyed on the control alone:

- Row 9: the newest stored activity has `accepted_risk`, `attestation` is `null`, and `status` is `passed`, `matches_profile`, or `exceeds_baseline`.
- Row 11: your SIEM store lacks an attestation as Failed (`control_failed`).
- Row 15: the attestation was most likely cleared.

While one is unresolved, flag nothing more for that control. Resolve it when a newer activity arrives, when the attestation shows in the endpoint's response, or when two runs in a row fit another row. A row 9 placeholder that resolves as `failed_check_accepted_risk` gets one review.